**Security work in natural language through Claude**

Prioritizing remediation, investigating threats, assessing risk and onboarding security teams are four tasks that, by one Claude marketplace listing's account, users can carry out in natural language "across your entire environment." The environment meant is the user's Miggo security environment, and the listing making the claim is Miggo, an MCP (Model Context Protocol) server that gives Claude access to Miggo's public API.